The maintainers of an open-source charting library run a bot that compares their docs with the code. Some of its reported mismatches turn out to be false, whole pages go unexamined, and it proposes rewrites before it has understood the API.

Each complaint matches a quality pattern named in the `Workflow` tool description of Anthropic's orchestration mode example for the Claude API (Python, `claude-opus-5-6`). `Workflow` is a custom tool that runs subtasks as parallel agents.

- Adversarial verification addresses false findings: a second wave of agents checks the first wave's findings against the source material.
- A completeness critic addresses gaps: one agent hunts for what the others missed.
- Multiphase sequencing addresses premature rewrites: understand, design, implement and review run as separate workflow calls, with results read between phases.

The maintainers can copy this wording into their own tool's description. Extra waves add subagent conversations, and fan-out multiplies token usage.